A new family has just signed on with the firm where Rafael handles client intake. They have uploaded a stack of documents, the firm's connected systems hold more information, and some details disagree from one place to another. Rafael needs one dependable set of information before anything goes into Wealthbox CRM.

The `orchestrate-onboarding-data` skill in the Wealthbox plugin for Claude is built for this stage. It does three things. First, it builds a verified onboarding data set from uploaded materials and connected systems. Second, it reconciles conflicting sources, which is the step that deals with the mismatched details Rafael noticed. Third, it routes the resulting information and work to Wealthbox. Both the reconciled information and the work arising from onboarding are routed there.